**Narrowing managed agents to a creation window**

To see only the agents created within a certain period, such as March 2026, a List Agents request (`GET /v1/agents`, Managed Agents beta on the Claude API) can set a lower bound, an upper bound, or both. The earliest time goes in `created_at[gte]` and the latest in `created_at[lte]`. These date-time filters are optional, and agents whose creation time equals either bound count as matches.

```bash
curl -g "https://api.anthropic.com/v1/agents?created_at[gte]=2026-03-01T00:00:00Z&created_at[lte]=2026-03-31T23:59:59Z" \
    -H 'anthropic-version: 2026-10-21' \
    -H 'anthropic-beta: managed-agents-2026-04-01' \
    -H "Authorization: Bearer $ANTHROPIC_API_KEY"
```